**Q: Two of my Claude API endpoints run code in the sandbox, and only one has web fetch enabled. Are they billed the same for code execution?**

They aren't, assuming the web tool is a current version. When a request includes `web_search_20260209`, `web_fetch_20260209` or a later version of either, code execution in that request adds nothing beyond standard token costs. The exemption is wider than dynamic filtering (the step where Claude filters web results with code before they reach the context window): code that Claude runs directly is covered as well.

Your other endpoint has neither web tool, so standard code execution pricing applies to it. The deciding factor is whether one of those web tools appears in that particular request.